A product manager trying the CLI application from the Claude Academy course "Introduction to Model Context Protocol" wants to ask about one of the documents on the server, but he can't recall its exact name.

The "@" mention solves this once resource reading is implemented in the client. The documents are Model Context Protocol (MCP) resources, which is information that a server exposes so that it can go directly into prompts. When he types "@" followed by a resource name, the CLI application shows the available resources in an autocomplete list. He moves through the list with the arrow keys and selects the one he wants with space. The content of that resource is then included in his prompt.